An engineering manager named Tobias is reading about an automated security check for pull requests. He asks a colleague why anyone would need to add to its checklist, given that it already looks for SQL injection, XSS and authentication issues.

The documentation for the Claude Code Security Reviewer Action, a GitHub Action that uses Claude to review code changes, answers by saying that organizations often have specific security concerns beyond those common categories. It names four origins for them. One is the technology stack, such as GraphQL, gRPC or specific cloud providers. Another is compliance requirements, with GDPR, HIPAA and PCI DSS as examples. A third is industry-specific vulnerabilities, as in financial services or healthcare. The fourth is custom frameworks and libraries.

Custom security scan instructions address these concerns: the `custom-security-scan-instructions` input takes a text file of extra categories and extends what Claude checks for.